The manager of a shared core facility is standardizing run records from several machines. Each record carries the machine's ID, a detection wavelength, a temperature and sometimes a flow setting, and she has been placing these beside the readings.

The instrument-data-to-allotrope skill in the Bio-Research plugin (anthropics/knowledge-work-plugins) says in its field classification guide that instrument settings in Allotrope Simple Model (ASM) output must be inside `device control aggregate document`, which holds a `device control document` array. The fields that belong there are `device type`, `device identifier`, `detector wavelength setting`, `compartment temperature`, `sample volume setting` and `flow rate`. Flattening them onto the measurement breaks schema compliance and loses semantic context. The guide's correct example is for a liquid handler:

```json
{
  "measurement identifier": "TEST_001",
  "device control aggregate document": {
    "device control document": [{
      "device type": "liquid handler",
      "device identifier": "Pod1"
    }]
  },
  "aspiration volume": {"value": 26, "unit": "μL"}
}
```